**Any vendor docs for running Claude agent tools on AWS Lambda MicroVMs or GKE? What about Vercel?**

Yes to all three. Each has a provider-published guide for hosting Claude Managed Agents self-hosted sandboxes (beta), the setup in which tool calls execute on infrastructure you control while Anthropic runs the agent. Cloudflare and Fly.io have guides too:

- AWS Lambda MicroVMs: https://docs.aws.amazon.com/lambda/latest/dg/microvms-integrations-claude-managed-agents.html
- GKE Agent Sandbox: https://github.com/GoogleCloudPlatform/kubernetes-engine-samples/tree/main/ai-ml/anthropic-agent-sandbox
- Vercel: https://vercel.com/kb/guide/run-claude-managed-agent-tools-with-vercel-sandbox
- Cloudflare: https://developers.cloudflare.com/sandbox/claude-managed-agents/
- Fly.io: https://docs.sprites.dev/integrations/claude-managed-agents/

The Fly.io guide is hosted at `docs.sprites.dev`, and the GKE Agent Sandbox guide is a directory in a GitHub samples repository. These five aren't the full list of providers with guides, and a worker can be built on any sandboxing platform.